The `conflicts` block is the part of a `_log.yaml` matter row that records conflicts clearance, as written by the `/matter-intake` skill in the litigation-legal plugin of Anthropic's claude-for-legal repository. It holds `status`, `method`, `cleared_by` and `cleared_date`, plus an `override` sub-block with `by`, `date` and `rationale`. The `override` fields are filled in only for what the skill calls a Path 3 bypass. With sample data, the block reads:

```yaml
  conflicts:
    status: cleared
    method: corporate-legal
    cleared_by: "K. Patel"
    cleared_date: 2026-04-20
    override:                   # populated only on Path 3 bypass
      by: null
      date: null
      rationale: null
```